**What still accepts temperature / top_p / top_k?**

Need the list of Claude models. Some of our traffic goes through Bedrock and Vertex.

**Answer:** On API version `2023-06-01`, the Claude 4.6 / 4.5 line accepts all three sampling parameters:

- Claude Opus 4.6
- Claude Sonnet 4.6
- Claude Haiku 4.5
- Claude Opus 4.5, until it retires on 2027-01-22

Older models that Amazon Bedrock and Google Cloud Vertex AI still serve accept them as well. Each of those platforms sets its own retirement schedule, so availability of an older model depends on the platform you call. None of this applies to API version `2026-10-21`, which rejects `temperature`, `top_p` and `top_k` on every model.